August 2025 is where the training data stops for the pair of Claude models numbered 4.6, namely Claude Opus 4.6 and Claude Sonnet 4.6. Anthropic calls this end date a knowledge cutoff. Something that took place in November 2025 lies past it, so Opus 4.6 and Sonnet 4.6 alike might be unaware of that event or lack accurate details about it.